**Q: I'm new to Claude Managed Agents. What is a "skill", and do I have to tell my agent when to use one?**

A skill is a reusable, filesystem-based resource that gives an agent expertise in a particular domain. It carries workflows, context, and best practices, and that material turns a general-purpose agent into a specialist.

You don't have to trigger a skill yourself. In Claude Managed Agents (beta), the agent uses a skill automatically when it is relevant to the task at hand. That holds for every kind of skill: the pre-built ones from Anthropic, the custom ones you author and upload, and those loaded from a mounted GitHub repository all work the same way.